A travel-planning chatbot successfully gets a summary of a long itinerary discussion from the Claude API. During review, a teammate notices that only the summarizing call opts into the beta, while the ordinary chat calls that follow do not.

That setup is incomplete. On-demand compaction, the beta feature that returns a signed `compaction` block summarizing a conversation, needs the `compact-2026-09-04` header in two places. The request that asks for the summary must carry it, and so must each later request whose messages include the signed block. In the Python SDK, with `history` beginning with that block, a follow-up call looks like this:

```python
response = client.beta.messages.create(
    model="claude-opus-5-6",
    max_tokens=16000,
    betas=["compact-2026-09-04"],
    messages=history,
)
```

This call has no `compaction` parameter, yet it still sends the header because the block is in `messages`.